By the time a visitor clicks "summarize" on a camping gear review site, the site's own search page has already found the matching reviews. The developer wonders whether Claude needs a lookup tool just to be handed them again.

It doesn't. The Claude Messages API accepts top-level search results: `search_result` blocks, each with a `source`, a `title` and text `content`, placed directly in the user message beside the question. Setting `"citations": {"enabled": true}` on every block makes the reviews citable.

This method fits three situations. The first is pre-fetched content, as on this site, where the results are already in hand. The second is batch processing, where multiple search results are handled at once. The third is testing citation behavior against known content. Real-time searches are better served by a custom tool that returns the blocks. Managed Agents accepts search results only in tool results, so the top-level method isn't available there.